`OPENAI_API_KEY`, `DEEPGRAM_API_KEY`, `ASSEMBLYAI_API_KEY` and `OPENROUTER_API_KEY` are the AI service key variables listed in the Zoom plugin's RTMS AI integration example, part of the anthropics/knowledge-work-plugins repository. The first three appear under the label "AI Services". The fourth has its own label, "OpenRouter (free models)", and carries the OpenRouter key.

```bash
# AI Services
OPENAI_API_KEY=sk-...
DEEPGRAM_API_KEY=...
ASSEMBLYAI_API_KEY=...

# OpenRouter (free models)
OPENROUTER_API_KEY=sk-or-...
```